**Q: We run Claude Code through Amazon Bedrock. Typing `/schedule` gives "Unknown command." Is my install broken?**

The likely cause is how you sign in. The `/schedule` command, which creates and manages Claude Code cloud scheduled tasks (a research preview feature), requires a claude.ai subscription login. It is unavailable when you authenticate with any of these:

* a Console API key
* an Anthropic profile or federation credential
* a cloud provider such as Amazon Bedrock, Google Cloud's Agent Platform, or Microsoft Foundry

Whenever one of the command's requirements isn't met, submitting it shows either `Unknown command: /schedule` or a message that explains why the command is unavailable. Bedrock authentication is on that list, so you need a claude.ai subscription login to use `/schedule`.